`output_config.effort` on a `fallbacks` entry is one of two ways to cap a single attempt in server-side fallback; `max_tokens` on the entry is the other. Either setting limits what that fallback model writes, which in turn restrains the cost of its attempt. Server-side fallback is the beta feature in which the Claude API takes a refused request, retries it on another model, and returns one response.